A hackathon team has one weekend to build a bird-sighting journal and can't wait for anyone's approval. They see two 5.2 models and wonder which they can call tonight.

Claude Fable 5.2 (`claude-fable-5-2`) fits, because it doesn't require access approval on the Claude API. It is also available on Amazon Bedrock (`bedrock-runtime`), Claude Platform on AWS, Claude Models on Google Cloud (Anthropic managed), Claude Models on Google Cloud (Google managed), and Microsoft Foundry.

Claude Mythos 5.2 (`claude-mythos-5-2`) has the same capabilities, but it is available only to organizations verified through Anthropic's verification programs, such as the Cyber Verification Program. An organization requests access by applying to the verification program that covers its use case or by contacting its Anthropic account team.